**Q: Our team lets Claude push commits. I heard there's an Anthropic action that demands extra human sign-off on those PRs but leaves purely human PRs alone. Is that right?**

Yes. It is called Agent Approval Check, a GitHub Action kept in the `agent-approval-check` directory of the anthropics/claude-code-action repository. It requires N human approvals, where you choose N, on any pull request that contains commits authored by an AI agent. An agent can be Claude, Claude Code, or any bot identity you configure. Pull requests with no agent activity are unaffected. The action's README says it is the same gate Anthropic runs internally on every agent-authored PR.